**Sizing a test matrix**

Before launch, a QA engineer for a moving-company quote aggregator plans to test the agent that fills in movers' web forms on every model and platform. He multiplies one model count by three platforms, assuming that each offers the same set.

The multiplication overcounts. The agent uses the browser use tool, in which Claude operates a browser that the application runs, and its model support through the Messages API varies by platform:

| Platform | Models listed |
| --- | --- |
| Amazon Bedrock (bedrock-runtime) | 13 |
| Claude Platform on AWS | 11 |
| Microsoft Foundry (hosted on Azure) | 7 |

That makes 31 combinations. A model that supports the tool on one platform may be absent from another: Claude Opus 5.6, for example, is listed on the first two but not on Microsoft Foundry (hosted on Azure). He builds each platform's column from its own list.